Luis, a nursing supervisor, posts a comment about a colleague's work and then spots a mistake in it. He wants to know whether the Claude link to Windmill only adds comments, or also has ways to change, remove and withdraw things.

The tool list for the Windmill HR connector for Claude, shown on its marketplace listing, names nine feedback tools:

```
feedback_create
feedback_delete
feedback_edit
feedback_load_visibility_setting
feedback_query
feedback_requests_cancel
feedback_requests_create
feedback_requests_query
feedback_shoutouts_load_config
```

For Luis, `feedback_edit` and `feedback_delete` appear next to `feedback_create`, and `feedback_requests_cancel` appears next to `feedback_requests_create`. The listing describes the feature as giving feedback and shoutouts, requesting feedback about anyone on the team, and querying everything that has been shared.